A team looking for the one change most likely to shrink the bill of a long-running agent on the Claude API has a clear answer in Anthropic's measurements. Because a 40-turn task sends its first turn 40 times, task cost grows with roughly the square of turn count. The lever that reduced agent-loop cost several-fold, provided cache hit rates were high, and that beat every other single lever on all models and benchmarks tested, is prompt caching.